MCP tunnels and dreaming are two features within the Claude Managed Agents beta that have narrower availability than the rest of the product. Both are in a more limited research preview. To enable either one, request access through the form at https://claude.com/form/claude-managed-agents. Claude Managed Agents itself, used with cloud or self-hosted sandboxes, needs no application.